**Q: I put my skill at `skills/deploy/SKILL.md` in the repo and mounted it in Claude Managed Agents. The agent never lists it. Isn't any `SKILL.md` picked up?**

Location matters, and the scanner is strict about it. At session start it announces (adds to the agent's system prompt) only files matching `.claude/skills/<name>/SKILL.md` at the repository root. Your path lacks the `.claude` parent, so it is ignored. Two other layouts are ignored as well: a bare `.claude/skills/SKILL.md` with no subdirectory, and a doubly nested `.claude/skills/a/b/SKILL.md`.

Move the file to `.claude/skills/deploy/SKILL.md` and create a new session, because the scan runs once per session. Discovery also requires an Anthropic-hosted (`anthropic_cloud`) environment, under the `managed-agents-2026-04-01` beta.